After a header cleanup, a library system's deploy check reports that it cannot find the newest revision of the cataloguing instructions uploaded to the Claude API. The check used to read a long number such as `"1759178010641129"`.

The instructions are a custom Agent Skill, and the number came from `latest_version`, the newest-version pointer that the Skills API returns when a request sends the `skills-2025-10-02` beta header. Its value is an epoch-microsecond string.

Requests without the header, which the Skills API no longer needs now that it is out of beta, return `latest_version_id` instead. That field holds a version ID such as `"skver_01AbCdEfGhIjKlMnOpQrStUv"`. The check should read the renamed field, or resolve the newest version with one call:

```
GET /v1/skills/{skill_id}/versions/latest
```

Sending the header again would restore the older field, since migrating away from it is optional.